**How often does Anthropic test an EFS customer-owned bucket?**

*And if the test passes, can I conclude that all the permissions are right?*

Anthropic checks a customer-owned storage bucket for Enterprise Frontier Safeguards (EFS, in beta) at two points. One check runs before a workspace uses the bucket for the first time. A daily check then covers every bucket that a workspace uses, plus every bucket with the status **Draining**, which means a workspace used it before and none does now.

A pass doesn't confirm all your permissions. The bucket's IAM roles for Transcripts and Safety Cases can be failing while the once-a-day check still succeeds, so a passing result isn't evidence that those roles work.